**A reviewer flagged `configs/production.json` in our Dockerfile as a leaked Anthropic secret. Are they right?**

*It has an organization ID and a workspace ID in it, which made them nervous.*

They're mistaken. `<config_dir>/configs/<profile>.json` is the config file of an Anthropic profile, the named configuration that the Claude SDK and the `ant` CLI read. It is non-secret, and it is safe to commit or to build into an image. It holds five things:

- `version`
- the `authentication` block
- `organization_id`
- `workspace_id`
- `base_url`

The reviewer may be thinking of the similarly named file at `<config_dir>/credentials/<profile>.json`. That one holds the cached access token and is secret. Check that your Dockerfile copies from `configs/` only.